An engineer inherits a language-exchange app in which several screens each watch for call activity on their own. Some updates reach the interface and others seem to vanish, with no clear pattern.

The app is built in Flutter on the Zoom Video SDK, which reports activity through event callbacks delivered to a listener. For callbacks that are not handled consistently, the Flutter troubleshooting guide in the partner-built Zoom plugin for Claude (in Anthropic's knowledge-work-plugins repository) gives three instructions:

- Register the event listener before critical actions.
- Avoid scattering listeners across multiple widgets, the building blocks of a Flutter interface.
- Centralize callback dispatch into one state path.

The first instruction deals with timing and the other two with structure. Following them, the engineer removes the per-screen listeners, registers the listener early, and routes every callback through a single path that updates the app's state.